One question settles whether a Claude Fable 5 agent needs a dedicated message channel: must anything reach the user word for word before the task ends? If the agent merely reports ordinary progress, the model's own summaries usually cover it. If the product relies on exact content or direct exchanges with the user in the middle of a run, add the client-side `send_to_user` tool.